Prompt caching can cost more than leaving caching off when a status line sits in the wrong spot. Anthropic's August 18, 2026 runs of a 20-issue triage job on Claude Sonnet 5, using the 5-minute cache, placed a 25-token status line at the front of the system prompt. Those runs read nothing from the cache, and their average of $4.24 USD exceeded what the same job cost uncached. A later re-run with the same configuration came in close, at $4.28 USD per run.